A skeptical portfolio manager has one test for an automated research assistant: if he asks about the same company twice, does it remember the first time or begin from zero?

Act 3 of the research-desk workshop, part of Anthropic's cwc-workshops repository for Claude Managed Agents, lets him check directly. He analyzes `NVDA` from the Scorecards tab, and the filing analyst agent leaves a note under `/companies/NVDA/` in the desk's memory store, the shared long-term knowledge that is mounted into every session as a filesystem.

Then he runs the same ticker again and reads the first events of the new session. The analyst finds its own previous note and updates it instead of starting over. The workshop describes this as the memory store doing its job.